**Q: Default intake topics for immigration and housing clinics in Claude's legal-clinic plugin?**

The legal-clinic plugin, in the anthropics/claude-for-legal repository, has generic intake defaults that two skills share: `client-intake` uses them, and `build-guide` shows them to the supervising attorney as a starting point for a practice-area guide.

For Immigration, the defaults cover status, entry, prior applications, country conditions, family, criminal history and timeline urgency.

For Housing, they cover housing type, what happened, lease, habitability and timeline.

A supervisor running `/legal-clinic:build-guide` can tell Claude which of these questions to keep, remove or rephrase, and which new ones to add for the clinic.